# Troubleshooting Failed Tool Calls in the MCP Inspector

When a call to an MCP server's tool fails, Claude receives an error message from the server. Break each tool deliberately in the MCP Inspector, the tool for testing MCP servers, so that you read those messages before a user meets one. What the Inspector displays tells you where the cause is. The cases below come from a room booking server with the tools `find_available_rooms` and `book_room`.

**The error names an input.** Sending `tomorrow` for `day` produces a message that names `day` and says that it should be a valid date. The message itself states the cause.

**The error is one the developers wrote.** Booking room 7, which doesn't exist, makes `book_room` return "No room has the ID 7". Again, the cause is in the message.

**The error is generic.** With the booking API down, the Inspector shows only "Error executing tool find_available_rooms". Open the MCP server's log, which in this case reads "All connection attempts failed". The log is in the Inspector's Console tab in the browser, and in the terminal when you use the command line.

**There is no result, only "Connection closed".** A typo in the command that starts the MCP server causes this. Reread that command.

**The server reads a key that you set in your terminal.** The Inspector does not forward your terminal's variables to the server. Add each variable the server reads, whether an API key or the URL of a test API, with `-e` at the end of the `npx` command:

```bash
npx @modelcontextprotocol/inspector python path/to/server.py -e ROOMS_API_KEY=YOUR_KEY
```